**When a resumed turn returns something unexpected**

Some responses in a resumed Claude turn match none of the known problems, such as a missing resumption token, a 400 error with a `resumption_` code, or a repeated stream delta marked `replayed: true`. The remaining step is to report the response to support and to include the identifier of that response, its request ID. This applies to requests that enable Resumable Messages, the beta feature for continuing unfinished turns (header `resumption-2026-10-08`). The beta is not available in AWS GovCloud on Amazon Bedrock.